The support agent at Lars's bicycle shop used to have a saved note about seasonal opening hours, and the note has vanished. Lars's developer wants to know whether it was deliberately removed and where that removal sits in the note's history.

Deletion of an agent memory document appears in the Claude Compliance API activity feed as `platform_memory_deleted`, a `PlatformMemoryDeleted` object.

```
GET /v1/compliance/activities?activity_types[]=platform_memory_deleted
```

The activity carries `memory_id` and `memory_store_id`, plus an optional `workspace_id`. Its optional `memory_version_id`, such as `"memver_01HX..."`, identifies the memory version produced by the change. For a deletion, this version is the deletion tombstone, the version that marks the removal, and the ID links the event to the version history. The developer matches `memory_id` to the missing note and then uses `memory_version_id`, when present, to place the deletion in that history.